"In a safety-critical industry, a hallucinated insight is potentially dangerous." The remark appears in Anthropic's customer case study about a physical AI company that detects hazards on heavy machinery in construction and mining and built its /loop platform with Claude. The speaker is that company's chief executive, Mark Richards of Presien.